**A running sandbox at the moment of unpausing**

A sandbox that survived a pause is a risk when the pause ends. On a self-hosted Claude Managed Agents server, any sandbox still running at that point can get its Git access and its gateway access back. A pause can't stop a compromised sandbox, so the work falls to you: stop each one that you suspect first, and send the unpause request afterward.